Web access for a Claude Managed Agents agent should be on only when the job as described needs the web, and a general-purpose or open-ended job keeps it off. For a job that calls for search but not fetching, the two tools can be set separately. With the Ruby SDK's beta API, those per-tool switches go in the `configs` array of the `agent_toolset_20260401` entry, beside `default_config`, which sets the permission policy that the toolset uses by default.

```ruby
tools = [
  {
    type: "agent_toolset_20260401",
    default_config: {permission_policy: {type: "auto"}},
    configs: [
      {name: "web_search", enabled: true},
      {name: "web_fetch", enabled: false}
    ]
  }
]
```